**I just want to kill a running Claude dream from my terminal. Do I need to send some JSON payload with curl?**

No payload is needed. Canceling a dream, the asynchronous job that reorganizes a memory store, is a POST with an empty body, and the dream's ID (`drm_...`) goes in the URL. On the Claude API the command is:

```bash
curl https://api.anthropic.com/v1/dreams/$DREAM_ID/cancel \
    -X POST \
    -H 'Content-Length: 0' \
    -H 'anthropic-version: 2026-10-21' \
    -H 'anthropic-beta: dreaming-2026-04-21' \
    -H "Authorization: Bearer $ANTHROPIC_API_KEY"
```

Set `DREAM_ID` and `ANTHROPIC_API_KEY` in your shell first. The `Content-Length: 0` header marks the body as empty. This stops a `pending` or `running` dream, whereas a `completed` or `failed` one returns a 400 error. The Dreams API is in research preview.